**Q: I set `OTEL_LOG_ASSISTANT_RESPONSES` to `0` for Claude Desktop on third-party (3P), so I assumed agent answers were gone from the OpenTelemetry export. Why do I see them in `tool_result` events from Code sessions?**

Auto mode explains it. In Auto mode, an agent passes its final response back as a tool input, whether it runs in the foreground or the background. If `toolDetails`, the category for tool input arguments, is listed in `otlpContentCapture`, the `tool_result` event for that call holds the agent's response, whole or in part. Setting the variable to `0` doesn't change that.

New Code sessions start in Auto mode by default, so a configuration like this one can send agent responses to your collector:

```json
{
  "otlpContentCapture": ["userPrompts", "toolDetails"]
}
```